Changes that Microsoft Entra ID, JumpCloud, Okta or another identity provider pushes over SCIM directory sync get their own attribution in the Claude Compliance API Activity Feed. The actor on such an activity lists a `directory_id`, a `workos_event_id` and an `idp_connection_type`. The last of these may be null, so code should not rely on seeing a value like `AzureSCIMV2` or `OktaSCIMV2`. To select these activities, match `actor.type` against `scim_directory_sync_actor`.